**Q: How do I archive a memory store in the Claude API, and can I bring it back later if I change my mind?**

You archive it with a POST request to `/v1/memory_stores/{memory_store_id}/archive`, putting the store's ID in the path. The answer to your second question is no: archiving a memory store can't be undone, so make sure you have the right store before you send the request.

```
POST /v1/memory_stores/{memory_store_id}/archive
```

This endpoint belongs to the beta part of the Claude API, and Anthropic's example requests send the header `anthropic-beta: agent-memory-2026-07-22`. A memory store is a named container for agent memories, scoped to a workspace, and a successful call returns that store as an object.